A game studio generates long quest scripts with several Claude models and wants to continue responses that stop partway. Before changing the pipeline, the lead engineer checks whether every model in the configuration qualifies.

Resumable Messages, a beta feature of the Claude Messages API (beta header `resumption-2026-10-08`), continues a stopped turn with a resumption token. It supports these models:

- Fable: `claude-fable-5-2`, `claude-fable-5-1`, `claude-fable-5`
- Mythos: `claude-mythos-5-2`, `claude-mythos-5-1`, `claude-mythos-5`
- Opus: `claude-opus-5-6`, `claude-opus-5-5`, `claude-opus-5`, `claude-opus-4-8`
- Sonnet: `claude-sonnet-5-6`, `claude-sonnet-5-5`, `claude-sonnet-5`
- Haiku: `claude-haiku-5-5`

The studio drafts with `claude-sonnet-5-5`, polishes with `claude-opus-5-6`, and writes short item text with `claude-haiku-5-5`. All three appear among the supported models, so the engineer can enable Resumable Messages across the whole pipeline.